**I set `stream=True` and expected plain words, but my notebook printed something called `RawMessageStartEvent`. Did I break it?**

Nothing is broken. In the Claude Python SDK, iterating over the result of `client.messages.create(..., stream=True)` yields raw event objects:

```python
stream = client.messages.create(
    model=model,
    max_tokens=1000,
    messages=messages,
    stream=True
)

for event in stream:
    print(event)
```

The output starts with a `RawMessageStartEvent`, followed by a `RawContentBlockStartEvent`. These correspond to the first two stages of a Claude API stream: a new message is being sent, and then a new content block begins. The generated text comes afterward in the ContentBlockDelta events. For words only, switch to `client.messages.stream()` and loop over `stream.text_stream`.